Missing Figma attachments were causing simple design-team tickets at Cyera to bounce back and forth several times. Joe Tustin, who said he is pushing hard for tickets to contain no errors when submitted, pointed to that pattern as the motivation for a fix. Cyera, a Claude Enterprise customer, now screens each ticket for errors before it can enter Asana, using what Tustin called gatekeeper agents.